Blue, red and gray are the button colors that the partner-built Zoom plugin's Message Card Components Reference, in Anthropic's knowledge-work-plugins repository, lists for Zoom Team Chat chatbot messages. A developer picks the color by naming a style on each button in the `actions` component. For a gray button the `style` is `Default`, for a red button it is `Danger`, and for a blue button it is `Primary`. The example button below appears in red.

```javascript
{ "text": "Reject", "value": "reject", "style": "Danger" }
```